The founder of a small agency that builds online stores wants a wall display of the team's daily Claude Code activity: sessions, commits, and pull requests. Before approving the side project, he asks what pulling those numbers would add to the bill and what has to be in place first.

The Claude Code Analytics API supplies those daily per-user metrics, and it is free for Claude Console organizations on the Claude API. The display therefore needs no budget line for the analytics calls, provided the agency is that kind of organization.

The prerequisite is access. This API is part of the Admin API, so the organization needs access to the Admin API to use it. With that in place, an organization admin creates a Console Admin API key on the Admin keys page in the Claude Console, and the display's backend passes it in the `x-api-key` header.